Claude Cowork, which lets Claude access local files and complete tasks autonomously, needs setup by admins to be rolled out well, according to Justin Spratt of Quantium, an AI and data analytics company headquartered in Australia. In a Q&A with Anthropic, he said admins have to actually set up roles for knowledge workers so that agents can act autonomously. After that mapping is in place, he said, "the information security guardrails fall into place."